**The restart at the end of a Claude for Government sign-in**

Claude Code restarts itself at the close of a Claude for Government sign-in (early access) because it has just fetched the organization's settings and must put them into effect. Before that, a user returning from the browser may find their email address in the terminal after the words **Signed in to Cloud gateway as**, which they accept by choosing **Yes, continue**. The message that follows, marking the connection, reads **Connected to Cloud gateway**.